**Q: I switched from `spend_limits().list` to the effective spend limits call in Rust, and my code that handles `BetaSpendLimit` no longer type-checks. Shouldn't they return the same thing?**

They don't. In the Anthropic Rust SDK, `client.beta().organization().spend_limits().effective().list(EffectiveListParams)` calls `GET /v1/organizations/spend_limits/effective`, and awaiting it returns `Page<BetaSpendSummary>`. Its items are `BetaSpendSummary` values, not `BetaSpendLimit` values.

```rust
// params: EffectiveListParams
// awaiting returns Page<BetaSpendSummary>
client.beta().organization().spend_limits().effective().list(params).await
```

The plain `spend_limits().list(SpendLimitListParams)` call is the one that returns `Page<BetaSpendLimit>`. The params types differ as well, so pass `EffectiveListParams` to the effective call. Both methods are in the SDK's beta namespace.